An engineer at a property management company has been asked to link the firm's Claude API tenant assistant to a vendor's hosted tools by Friday. She wants an ordered checklist for the ticket.

The vendor runs a remote MCP server, which provides remote access to services and tools through the MCP protocol. Claude reaches it through the Anthropic MCP connector API. Connecting takes three steps:

1. Review the documentation for the specific server you want to use.
2. Ensure you have the necessary authentication credentials.
3. Follow the server-specific connection instructions provided by the company.

For her ticket, step one is reading the vendor's server documentation, step two is obtaining whatever credentials that server requires, and step three is applying the vendor's instructions. She should also review the server's security practices and terms before connecting, and go ahead only if she trusts it.